**Moving from the Claude API to Microsoft Foundry: fewer citation-capable models?**

*My understanding was that third-party platforms support citations on only a subset of Claude models. Should I expect that after migrating to Microsoft Foundry?*

No, that understanding doesn't match how citations are offered. Citations let Claude return the exact passages from your documents that support its answer, and Microsoft Foundry has the same availability for them as the first-party Claude API. On both, the feature is available in the Messages API, on all models, and its status on both platforms is stable. A migration to Microsoft Foundry therefore doesn't force a model change for the sake of citations. Managed Agents is the place where citations are not available, and that is a matter of which API you call.